**Will linked apps work away from the desk?**

Devon drives a delivery route and spends little time at a computer. He wants to know whether apps like AllTrails and Spotify, linked to Claude, are something he can use only on his home machine or also on the Android phone he carries all day.

The feature he is asking about is connected apps, which are outside apps that Claude can access on a person's behalf. They are available on Claude, on Claude Desktop, and on Claude for iOS/Android, so Devon's phone is covered along with his computer. One caveat applies to mobile: installing an app there is currently in beta. If Devon decides to add a new app from Claude for Android, or a coworker does so from Claude for iOS, that installation step is the part still in beta.